**Decision guide: which route to AI Companion fits a Zoom integration?**

The partner-built Zoom plugin for Claude, found in Anthropic's knowledge-work-plugins repository, includes a Meeting SDK reference on AI Companion. Its guidance can be applied as two questions asked in order.

**1. Is the integration a bot, an AI notetaker or another automated processor?**

If so, the Zoom Meeting SDK is the wrong tool. The reference states that the Meeting SDK is for human use cases only and does not support bots or AI notetakers. It says to use **rtms** for bot or automated AI processing. If people are the ones using the embedded meeting, continue to the next question.

**2. Is the app native or web?**

Native apps have an AI Companion controller, an object for checking status and available features. Look for the name that matches the platform:

- Android uses `InMeetingAICompanionController`.
- iOS uses `MobileRTCAICompanionController`.
- Windows uses `IMeetingAICompanionController`.
- macOS uses `ZoomSDKMeetingAICompanionController`.

Web is listed as limited and settings-based. The Zoom Web SDK exposes no direct AI Companion controls. What AI Companion does there is decided by account settings, meeting settings and host controls, and the Web SDK respects these settings automatically. A web app can still check the meeting info for AI-related settings by passing a callback to `ZoomMtg.getCurrentMeetingInfo`:

```javascript
ZoomMtg.getCurrentMeetingInfo(function(result) {
  console.log('Meeting info:', result);
});
```